A wealth adviser reads an audit of his projection spreadsheet and sees two rows about very different things. One points at `=A1*1.05`, and the other says the cell colors are applied unevenly. He wonders why they carry different grades when neither reports a wrong total.

The audit-xls skill in the earnings-reviewer plugin of Anthropic's anthropics/financial-services repository separates these cases for Claude. A Warning finding is something risky: hardcodes, inconsistent formulas or edge-case failures. The `1.05` in his formula is a hardcode, a typed-in number that should be a cell reference. An inconsistent formula breaks the pattern of its neighbors, and an edge-case failure is a model breaking at, for instance, 0% or negative growth.

An Info finding concerns style or best practice: color coding, layout or naming. The uneven colors belong there. Wrong output gets the third grade, Critical.